**When I open a pull request, how does Claude Approvals decide what it needs? What if two rules match?**

Claude Approvals, a GitHub pull request check in public beta on Team and Enterprise plans, goes through three steps. First it reads the policy file on the repository's default branch. Next it finds the rules in that policy that apply to the pull request, and where several apply, it takes the strictest. Last, it counts the approvals.

The result shows up on the pull request as a check and as a comment from Claude that gives the reasons. An approving review from Claude appears as well, but only if the policy allows Claude to approve. So with two matching rules, expect the more demanding one to decide the outcome.